Mei leads a small design agency and wants a weekly digest of the recaps from all the team's calls. Her developer's first version can fetch a single recap but cannot produce a list of them for the account.

The cause may be the permission it holds. The classic OAuth scopes reference in the Zoom plugin for Claude describes `meeting_summary:read` as "View your meeting summaries" and associates it with only one API, Get a meeting or webinar summary. The scope `meeting_summary:read:admin`, described as "View all user meeting summaries", covers that same call and adds List an account's meeting or webinar summaries. To build the digest, the developer requests `meeting_summary:read:admin`, uses the list call to find the account's summaries and then uses the get call for each one. An app showing one person a single recap of their own fits `meeting_summary:read`.